A developer at a car rental company wrote a job that drops renewed certificate files onto the two backup machines behind Claude's fleet tools. It swaps the files in with `mv` on both at once and restarts nothing. The machines keep serving the old certificate.

On an MCP tunnel in Claude Enterprise, a running proxy doesn't see a file that `mv` or `install` replaced. After each renewal or new certificate authority (CA), the developer updates the added Docker Compose hosts one at a time:

1. Copy `data/tls.crt` and `data/tls.key` from the first host, the one set up first.
2. Give both files owner `65532` and mode `0600`, and delete any transfer copy.
3. Create both containers again so that the new files load.

His job needs two fixes: the third step, and finishing one host before starting on the next.